# Worked Example: A Conflicting Legal Fact During Clinic Setup

A clinical professor runs `/legal-clinic:cold-start-interview`, the setup skill of Anthropic's `legal-clinic` plugin for law school clinics. The steps below follow the skill's instructions to Claude.

**The role.** She answers that she is the supervising attorney, and her role, name and jurisdiction are recorded under `## Who's using this` in the plugin config. The skill asks this because a clinic operates under a student practice rule that requires supervision by a licensed attorney, solicitor, barrister or other authorised legal professional in its jurisdiction. The supervision model, consequential-action gating and ethics preconditions are hers to decide.

**The disclosure question.** Among the ethical preconditions, she is directed to review ABA Formal Opinion 512 (2024), any AI guidance from her state bar, and four Model Rules of Professional Conduct: 1.1 on competence, 1.4 on communication, 1.6 on confidentiality and 5.3 on supervision of nonlawyer assistance. She decides whether and how the clinic tells clients about AI use, and the practice is documented.

**The conflict.** Later she states a threshold that differs from Claude's understanding. The skill covers this case for any rule citation, statute number, case name, deadline, threshold, jurisdiction or registration number that Claude can sanity-check. The check happens before the fact is written into the configuration. If her statement conflicts with Claude's understanding or with something she pasted, Claude is to raise it in words like these:

> "You said the threshold is X; my understanding is Y — can you confirm which goes in the profile? `[premise flagged — verify]`"

**The reason.** CLAUDE.md is the file holding the clinic's profile, and other skills read from it. The skill says a wrong fact written there propagates into every future output, and it calls catching the error at setup "one of the highest-leverage moments in the product."